**Thread helper, manual resume, shortest path?**

There are two options in the Claude SDK, and neither involves handling the token. For a turn paused under Resumable Messages (beta), either create a new tool runner on the thread, or send a request with no messages. The thread helper, the SDK's helper for message threads, attaches the resumption token for you in both cases.

This differs from calling the Claude API directly, where you place the token in the `resumption` object yourself. If you'd prefer not to trigger the resume at all, the SDK's automatic resuming makes the thread helper continue paused turns without either step.